Which argument comes first, the model or the token limit? A junior developer building a PHP dog-grooming appointment assistant keeps asking this while typing her first call to Claude, and she has started writing the values in a bare comma-separated row.

The Anthropic PHP SDK, for PHP 8.1.0 and higher, uses PHP named parameters, so each value is labeled where it is passed. For `$client->messages->create(...)`, `maxTokens:` holds the token limit, `messages:` holds an array of entries with `role` and `content` keys, and `model:` holds a constant from `Anthropic\Messages\Model`:

```php
use Anthropic\Messages\Model;

$message = $client->messages->create(
    maxTokens: 1024,
    messages: [['role' => 'user', 'content' => 'Write a reminder for a poodle trim']],
    model: Model::CLAUDE_OPUS_5_6,
);
```

Names are mandatory in one case. Any parameter that has a default value must be set by name and cannot be supplied by position.